`models` and `messages` are addressed in the Anthropic CLI (`ant`) by their plain names, since only beta resources carry the `beta:` prefix. The first line below lists models. The second sends a user message to `claude-opus-5-6`, with `--max-tokens` set to 1024 and the message given in relaxed YAML with unquoted keys.

```sh
ant models list
ant messages create --model claude-opus-5-6 --max-tokens 1024 --message '{role: user, content: "Hello"}'
```